Claude Tag rule events, `ccr_agent_proxy_rule_created` and `ccr_agent_proxy_rule_updated`, can be compared in the Activity Feed to see how a domain entry or a Bundle credential's hosts and paths changed. That comparison has a limit: it doesn't show an edit to the text of a path pattern or path prefix, since no rule event holds that text. To get the current text, read the domain entry or read the credential. The Claude Tag API is in beta and available to Claude Enterprise organizations only.